**Q: Should I wait for MCP tunnel access before wiring our weather-data MCP server into my Messages API app? The server is open to the internet.**

There's nothing to wait for, because a tunnel isn't the feature you need. A Model Context Protocol (MCP) server that's reachable from the internet gets a direct connection. In an app built on the Messages API, use the Messages API MCP connector. If you later build an agent on Claude Managed Agents, use the Claude Managed Agents MCP connector for the same server.

MCP tunnels, which are in research preview on Claude Platform, give Claude a path to an MCP server inside a private network. Your weather-data server isn't in that position.